`undefined: approve` is what the compiler says after the developer of a farm inventory tool copies a Claude Managed Agents streaming loop into Go. She goes looking for the missing import.

There is nothing to import, because `approve` is application code. It decides whether a paused tool call may run, taking the streamed event and returning a `bool`. It either asks a person or applies the application's own rule, and it denies when the program runs unattended.

```go
func approve(e anthropic.BetaManagedAgentsStreamSessionEventsUnion) bool {
    if unattended { // the application's own flag
        return false
    }
    return askFarmManager(e.ID) // the application's own prompt
}
```

With the Anthropic Go SDK (under `client.Beta`), the loop calls `approve(current)` for any event whose `EvaluatedPermission` equals `anthropic.BetaManagedAgentsAgentEvaluatedPermissionAsk`. A `true` becomes an allow confirmation, and a `false` leaves the default deny in place.